The volunteer who maintains a charity's grant-report agent compares two sessions. One waited a weekend for a treasurer's answer and added no runtime. The other hit an error, said nothing more, and kept adding it.

With async tools in Claude Managed Agents, runtime accrues whenever the session is `running`, including while the agent only waits for a script or for a call that the server runs. A call that waits on you accrues no runtime once nothing else runs and the session is idle, which explains the weekend.

The second session fits another rule: refusals and errors can stop the agent but leave its scripts open. Runtime accrues while they work, and can also accrue while the server has paused them because the agent has a lot of unread output. Sending a `user.interrupt` ends those scripts.